**Building a progress bar for my Claude agent. Which SDK property returns the leftover task budget?**

None does. With task budgets (beta on the Claude API, header `task-budgets-2026-03-13`, models such as `claude-opus-5-6`), the countdown of remaining tokens is visible only to the model. Responses have no remaining-budget field, the `usage` object holds no `task_budget` information, and the SDK offers no accessor.

To track spend on your side, sum token usage across the requests in your loop. When carrying a budget across compaction, you can pass your own figure forward in the `remaining` field of `task_budget`. Treat your progress bar as an estimate: if the client resends full history on each request, its count might differ from the budget Claude is tracking.